**Q: I read Claude Code's stream-json output from a script, and I want to see what the subagents write and think. Is there an option for that?**

Yes. Claude Code 2.1.211 added one, in two forms. You can pass the `--forward-subagent-text` flag on the command line, or use the `CLAUDE_CODE_FORWARD_SUBAGENT_TEXT` environment variable. Either one includes subagent text and subagent thinking in the stream-json output. A subagent is an agent that the main Claude Code session launches to handle delegated work, so with forwarding on, your script receives what those delegated agents wrote and their thinking. Both the flag and the variable arrived in 2.1.211, so you need that version or a later one.